# Which crate does which job in a Rust MCP client?

This guide is for someone deciding whether to follow the Rust path of the Model Context Protocol (MCP) "Build an MCP client" tutorial, docs version 2026-07-28, and what to reach for once inside it.

**Can I start?** Yes, if you have Rust and Cargo 1.88 or newer, an Anthropic API key, and an MCP server to connect to. The server does not have to be written in Rust: Python, Node.js and executable servers all qualify.

**Where do the MCP types come from?** They come from three modules of `rmcp`, the Rust MCP SDK.

- Use `rmcp::model` for `CallToolRequestParams`, `CallToolResult`, `ClientCapabilities`, `ClientConfig`, `Implementation`, `ProtocolVersion` and `Tool`.
- Use `rmcp::service` for `ClientLifecycleMode`, `ClientServiceExt`, `RoleClient` and `RunningService`.
- Use `rmcp::transport` for `TokioChildProcess`.

**What checks a tool's structured result?** The `jsonschema` crate does, at version 0.59. A tool may declare an `outputSchema`, and `rmcp` does not validate results, so the client validates them against the declared schema itself.

**What calls the Anthropic Messages API?** That job goes to `reqwest` 0.13 with its `json` feature.

**Which other versions and features do I declare?** The remaining entries in `Cargo.toml` are these:

```toml
anyhow = "1.0.104"
serde = { version = "1.0", features = ["derive"] }
serde_json = "1.0.151"
tokio = { version = "1.53", features = ["full"] }
dotenvy = "0.15.7"
```